`product: null` appears in a Claude Enterprise Analytics API cost or usage report grouped by `product`, on rows that aren't attributed to a known product. Part of the usage and cost from the most recent hours can land in these rows. That recent portion has no user attached either, which is why `user_usage_report` and `user_cost_report` omit it. A later data refresh assigns the product, along with the user when one exists.